**Do I have to download pages myself before Claude can read them?**

*I've always assumed the Claude API only sees text I put in the prompt, so my code scrapes a URL and pastes the page in. Is that still the only way?*

No. Claude Platform has a web fetch tool that retrieves and reads content from specific URLs, which adds live web content to Claude's context. Web fetch is a server tool: Anthropic runs it, so the API performs the fetch and you see the call and its result in the response. The basic version has the type `web_fetch_20250910`.

To control which sites the tool can reach, set `allowed_domains` or `blocked_domains` on the tool object, but not both in one request. Web fetch matches on the domain only, so an entry containing a path never matches a fetch URL.